Log messages emitted by the Anthropic TypeScript SDK serve a single purpose, which is debugging. This holds for all of them, whether the level comes from the `logLevel` client option or the `ANTHROPIC_LOG` environment variable. Their format may change between releases, and so may their content, which means a line seen in one version of `@anthropic-ai/sdk` may read differently in another.